**Q: Is HIPAA eligibility in Claude Managed Agents decided feature by feature? I'm wondering whether leaving dynamic workflows off makes a difference.**

Leaving it off changes nothing here. Claude Managed Agents is not eligible for HIPAA, and that status applies to all Managed Agents sub-features. Dynamic workflows, the beta feature that lets an agent write a program to run many agents and start runs of it, is one of those sub-features, so it's not eligible either. An agent is in the same position whether the `workflows` setting in its `multiagent` block is on or off.

Don't carry over the exception from zero data retention (ZDR). Self-hosted Managed Agents under Legacy ZDR is an exception to ZDR ineligibility, and no such exception is listed for HIPAA.